# Annotated listing: the body of a session-file download loop in Go

The loop below, written with the Anthropic Go SDK, copies the files of one Claude Managed Agents session to disk. The variable `params` is an `anthropic.BetaFileListParams` scoped to that session. Numbered comments match the notes that follow.

```go
outDir := filepath.Join("session_files", session.ID)
if err := os.MkdirAll(outDir, 0o755); err != nil { // (1)
    panic(err)
}
files := client.Beta.Files.ListAutoPaging(ctx, params) // (2)
for files.Next() {
    f := files.Current()
    if !f.Downloadable { // (3)
        continue
    }
    resp, err := client.Files.Download(ctx, f.ID, anthropic.FileDownloadParams{}) // (4)
    if err != nil {
        panic(err)
    }
    data, err := io.ReadAll(resp.Body)
    resp.Body.Close() // (5)
    if err != nil {
        panic(err)
    }
    if err := os.WriteFile(filepath.Join(outDir, f.ID), data, 0o644); err != nil { // (6)
        panic(err)
    }
}
if err := files.Err(); err != nil { // (7)
    panic(err)
}
```

1. Every session gets a directory of its own, named after the session ID.
2. `ListAutoPaging` returns an auto-paginating iterator. `Next()` advances it and `Current()` yields a file with `ID`, `Filename` and `Downloadable` fields.
3. Appearing in the list does not make a file retrievable. When `Downloadable` is false, a download attempt fails with a 400 error, so those entries are skipped.
4. The namespace changes on this line. Listing by session goes through `client.Beta.Files`, whereas the download goes through `client.Files` with an empty `anthropic.FileDownloadParams{}`.
5. The content arrives in `resp.Body`, which is read fully with `io.ReadAll` and then closed.
6. The name on disk is the file ID. `Filename` was picked by the agent or by whoever uploaded the file, so the program does not use it as a path.
7. The iterator reports its error through `files.Err()`, which is checked once the loop has ended.